`entry.models`, as the Anthropic Python SDK exposes it, is the `models` field of a `model_group` entry in Claude Platform's Rate Limits API. A model group is a set of models that share rate limits, and this field enumerates every model ID and alias that counts against the group. Dated IDs such as `claude-sonnet-4-5-20250929` appear there, and so do undated aliases such as `claude-sonnet-4-5`. Only models that your organization has access to are included, so the list can differ from one organization to another.